**Using AWS credentials to archive a Claude memory store**

Teams that authenticate with an AWS access key, secret key and session token archive a memory store, the workspace-scoped container for agent memories, by signing the POST with SigV4. The region appears twice, in the hostname and in the signing string, and a header carries the workspace ID. Archiving is permanent. This is the Claude Platform on AWS form of the beta Archive a Memory Store call:

```bash
curl https://aws-external-anthropic.$AWS_REGION.api.aws/v1/memory_stores/$MEMORY_STORE_ID/archive \
    -X POST \
    -H 'anthropic-version: 2026-10-21' \
    -H 'anthropic-beta: agent-memory-2026-07-22' \
    --aws-sigv4 "aws:amz:$AWS_REGION:aws-external-anthropic" \
    --user "$AWS_ACCESS_KEY_ID:$AWS_SECRET_ACCESS_KEY" \
    -H "x-amz-security-token: $AWS_SESSION_TOKEN" \
    -H "anthropic-workspace-id: $ANTHROPIC_AWS_WORKSPACE_ID"
```